**Which model QuickDesign picks for product and avatar edits**

Suppose an avatar must wear or hold a product and the product's detail has to be pixel-faithful, using three reference images: the avatar, a side view of the product and a top view. Or suppose a picture needs a new angle, glasses removed, or a full mouth made empty. For these jobs, and for white-background product shots, lifestyle composites and images styled to a brand kit, the QuickDesign skill in the GitHub repository anthropics/claude-plugins-community points to Nano Banana 2 (Gemini 2.5 Flash Image, slug `nano-banana-2`).